**Reusing a chat payload for estimates and bulk jobs**

An online furniture store has one function that builds requests for its live shopping assistant. The developer reuses it to estimate conversation size and to run an overnight bulk job, and both fail.

The function adds `thread`, the parameter for message threads, a Messages API beta (header `message-threads-2026-08-12`) that keeps a conversation on the server between turns. Neither Message Batches nor token counting works with it. In a batch, a request item containing `thread` ends with an `invalid_request_error`, which shows up in the batch results. A token counting request containing `thread` is rejected with a 400 error.

Both paths need a payload without `thread`. To size a threaded conversation, submit the full conversation for counting, along with `system` and `tools`, even though the live continue requests omit those fields and send only new messages.